# Worked example: reading the token usage of a Claude dream

A dream in the Claude API's Dreams API (beta and research preview) is a background job that reads a memory store and past sessions and writes a reorganized store. Its token counts are in `usage`, an object of type `BetaDreamUsage` made of four int32 numbers. Suppose that polling returns this excerpt, with illustrative values:

```json
{
  "status": "completed",
  "usage": {
    "cache_creation_input_tokens": 30000,
    "cache_read_input_tokens": 210000,
    "input_tokens": 12000,
    "output_tokens": 8000
  }
}
```

**Step 1: are the numbers final?** Yes. Counts stop changing when a dream is `completed` or `failed`. Had the status been `canceled`, they could still move.

**Step 2: interpret each field.**

- `input_tokens` is 12,000. The figure covers only input that was neither read from the prompt cache nor written to it.
- `cache_creation_input_tokens` is 30,000. These input tokens were written to the prompt cache, and the one number combines the 5-minute and 1-hour cache durations.
- `cache_read_input_tokens` is 210,000, the input that came from the prompt cache.
- `output_tokens` is 8,000, the tokens that the model generated for the dream.

**Step 3: total the input.** Since `input_tokens` excludes cache traffic, all three input fields are needed: 12,000 + 30,000 + 210,000 = 252,000 input tokens. A report that used `input_tokens` alone would show 12,000 and miss the 240,000 tokens that passed through the cache.

**Step 4: note what can't be derived.** The four fields don't split the 30,000 cache-write tokens by duration, so this object can't show how many belonged to the 5-minute cache and how many to the 1-hour cache.